Renjie Li, Engineering Lead for Cresta's Conductor agent builder, described a balance that agent builders have to strike. "You don't want to go too deterministic, otherwise you create a giant decision tree trying to map out every possible branch," Li said. Li added that some enterprise-critical workflows need to work all the time, "especially for highly regulated industries with low risk tolerance," and that Conductor helps discover and harden those deterministic requirements.